**Can I trust a 200 response as proof that a sandbox call is allowed?**

*Experienced with the Claude API, newer to Managed Agents. My habit: if it succeeds, it's permitted. Does that hold for code in a `limited`-networking cloud sandbox?*

Not at the moment. In Claude Managed Agents (beta), some errors for restricted Claude API calls reach limited sandboxes in stages, so a successful response shows only that the call works now. The API accepts many affected calls before December 14, 2026. One example is a Messages API call made with a key from your company's second Claude organization, which otherwise fails with a 403. Judge each call by what it does and which organization owns its key, and move the affected ones out of the sandbox before December 14, 2026.